Marisol runs a small ceramics studio and built its website on Webflow two years ago. The site looks good, but it rarely appears in search results, and few visitors leave their contact details. She has heard she should "do an audit" and doesn't know what she would do with one afterward.

One tool aimed at this problem is Webflow SEO & Lead Generation – Automations.app, a plugin listed in the Claude marketplace on claude.com. Its listing says it audits a Webflow URL and turns gaps in SEO (search engine optimization) or lead capture into practical changes. That covers both of Marisol's complaints: being found, and collecting inquiries from people who arrive. The starting point is the address of her Webflow site. The plugin audits that URL and converts the gaps it finds into changes she can make.